**Order of checks in a channel's inbound handler**

The inbound handler of a Claude Code channel is the callback that receives messages from the chat platform. With permission relay it gates on the sender, then tests for a verdict, and forwards as chat last. In this TypeScript outline, `allowed` is the sender allowlist and `PERMISSION_REPLY_RE` matches `yes <id>` or `no <id>`:

```ts
if (!allowed.has(message.from.id)) return
const m = PERMISSION_REPLY_RE.exec(message.text)
if (m) {
  // emit notifications/claude/channel/permission
  return
}
// forward with notifications/claude/channel
```

Channels are in research preview; Team and Enterprise organizations must explicitly enable them.